**My understanding is that the bar question skill in the Law Student Plugin accounts for which state's exam I'm taking. Correct?**

Yes. In Anthropic's claude-for-legal Law Student Plugin, `/law-student:bar-prep-questions [subject]` is jurisdiction-aware across UBE, NextGen, and state-specific exams. It produces bar prep questions in either MBE or essay form for the subject you name. The skill also flags the majority or UBE rule against your own state's rule, so you can see which is which while you practice. Your bar jurisdiction is one of the things the plugin collects about you in its first-run interview, `/law-student:cold-start-interview`.